Activity recording can begin in a single Claude Console organization without reaching its Claude Enterprise parent or the other organizations under that parent. Suppose three Console organizations are linked to one parent and only one accepts the terms for Enterprise Frontier Safeguards (EFS) and Enterprise Data Controls. That acceptance turns on the Compliance API for the accepting organization and spreads to nobody else in the tenant. Switching the API back off is not something that organization can do itself.